**Own-child messages on a Claude Code inbox socket**

Own-child messages are posts to a Claude Code session's inbox socket that come from the session's own child processes, such as a hook or Bash command. Socket posts normally face the same inbound controls as any other cross-session message, but when no `crossSessionInbound` value applies, Claude Code delivers a message it verifies as own-child. Verification uses process evidence or the session's token. If neither works, the message counts as asserting no permission class, and a session that bypasses permission prompts holds it for your approval.